The Meeting SDK Unreal Guide, from the partner-built Zoom plugin for Claude, gives this as the second step of its practical guidance: "Confirm C++ wrapper method availability vs Blueprint wrapper availability." The Zoom Meeting SDK wrapper for Unreal Engine is exposed through both C++ and Blueprint, so the step asks a developer to check whether a given method is offered in the C++ wrapper, in the Blueprint wrapper or in both.